**I have to summarize Claude Fable 5.2 for my manager: purpose, price, platforms, catches. What are the basics?**

Anthropic launched Claude Fable 5.2 (`claude-fable-5-2`) on November 9, 2026, for demanding reasoning and long-horizon agentic work. It cost $8 USD per MTok (million tokens) of input and $40 USD per MTok of output.

At launch it was available on:

- the Claude API
- Amazon Bedrock (`bedrock-runtime`)
- Claude Platform on AWS
- Claude Models on Google Cloud (Anthropic managed)
- Claude Models on Google Cloud (Google managed)
- Claude in Microsoft Foundry

The catch to mention is data retention. Claude Fable 5.2 required 30-day data retention and wasn't available under zero data retention unless Anthropic expressly authorized it.